Because one issuer, `https://accounts.google.com`, serves Cloud Run, Compute Engine, Cloud Functions, App Engine and GKE with Workload Identity, Anthropic's Workload Identity Federation (WIF) tells Google Cloud workloads apart through federation rules and not through issuers. Each rule should accept no more than its use case needs in order to reach the Claude API; leaving it broad is the mistake to avoid. The place to tighten it, with an exact subject, email address and audience, is the rule's `match` block.